**Q: Some of our code has to work before anyone logs in. Am I right that the Claude Security attack surface stage won't try to push all pre-login code behind authentication?**

Yes. In the Default Attack Surface Reduction stage of Anthropic's Claude Security plugin for Claude Code, the authentication axis asks whether an unauthenticated attacker can reach a piece of code. The stage acknowledges that in many cases code is meant to be reachable pre-authentication. Claude's goal is to find the cases where that reachability was not intentional, and to move code post-authentication where that is the developer's intention.

A separate axis, interaction, asks whether reaching the code requires any action by a victim. It runs from 0-click, where no action is needed, to 1-click.